An expired JWT, an issuer mismatch and a failed claim match all produce identical response bodies when Anthropic denies a Workload Identity Federation exchange. Each comes back as `401` `authentication_error` with the text `Authentication failed`, which keeps callers from working out how a federation rule is configured. Code that inspects the response cannot tell these cases apart. To learn which check failed, find the attempt in the Claude Console's authentication history (`https://platform.claude.com/keys/workload-identity?tab=history`), where the entry carries the deny reason.